An IT director is stuck between two proposals: give every employee an AI assistant, or build automated agents for customer work. He would like to see how a large company has divided the two.

JAKALA, a data and AI company headquartered in Milan, runs Claude on both tracks, as Anthropic's case study describes. The first is what the study calls the productivity layer: Claude Enterprise, deployed to more than 3,000 employees, including data scientists, AI consultants, planners, platform engineers, and corporate functions. The second is the production layer: a network of agents built on the Claude Agent SDK, which JAKALA deploys in client environments. Staff use Claude Enterprise for their own work, while the Agent SDK agents carry out work on client accounts.